A paralegal supporting a New York commercial case worries that the supervising partner will not notice which state's version of a claim the proof chart relies on. The claim-chart skill of the litigation-legal plugin, in Anthropic's claude-for-legal GitHub repository, puts that information at the top.

When the Delaware, New York or California formulation of a claim differs materially from the baseline elements, the civil chart opens with a one-line callout. The template reads:

> **Jurisdiction note:** You told me this is a [DE/NY/CA] matter. Here's how [jurisdiction]'s formulation differs from the baseline: [divergence]. The chart below uses the [jurisdiction] formulation. If that's wrong, say so and I'll reload.

The note states the divergence, says which formulation the chart follows, and offers a reload. The partner sees the choice in the first line and can correct it before reading any row.